**A colleague told me the MCP server for Autodesk Fusion is hosted remotely somewhere and Claude dials into it. Did they get that right?**

Your colleague is mistaken about where it runs. The Fusion MCP server, which connects Claude to a live Autodesk Fusion session, runs on your own machine. The Autodesk Fusion listing in the Claude marketplace calls this a "Local-only connection" and says that running the server on your machine keeps your design data private and secure. That privacy and security statement is the listing's claim. The local design also shows in the setup: Fusion has to be installed and running locally, and you enable the server within Fusion.